`execute_command`, a method in Anthropic's Python `BashSession` example for the Claude API bash tool, sends each command to one long-lived bash process. A pipe to a live process never reports end-of-file, so the method echoes a sentinel, a unique marker line, after the command and reads stdout until that marker appears:

```python
sentinel = f"__CLAUDE_BASH_DONE_{uuid.uuid4().hex}__"
self.process.stdin.write(f"{command}\necho {sentinel}\n")
self.process.stdin.flush()

output = []
for line in self.process.stdout:
    if sentinel in line:
        break
    output.append(line)
return "".join(output)
```